**Q: Switched to a just-released Claude model. Claude Code says it doesn't recognize it. Which setting do I add?**

Possibly none. When the model is newer than the Claude Code version you have installed, update first by running this in your shell:

```bash
claude update
```

If Claude Code recognizes the model ID after the update, you don't need to configure anything else, and the warning stops appearing when you start a session on that ID. The update matters because Claude Code assumes a context window for any ID it doesn't recognize and auto-compacts the conversation to fit that assumption, which can differ from the model's real window.